**`journaled(prompt, compute)`: the lookup step**

`journaled(prompt, compute)` is a Python helper in Anthropic's orchestration mode example for the Claude API that returns a recorded subagent result when one exists. Its key is the SHA-256 hex digest of the prompt, so reuse requires exactly the same prompt text. On a hit, it prints the first 12 characters of the key to stderr and returns the stored value; `compute()`, the callable that would run the subagent, is never invoked.

```python
key = hashlib.sha256(prompt.encode()).hexdigest()
cached = _load_journal().get(key)
if cached is not None:
    print(f"[journal] cache hit for {key[:12]}", file=sys.stderr)
    return cached
result = compute()
```